**Q: We're running a load test at 3 p.m. and need a higher cap on one Claude workspace. I planned to bump it through the API a minute before we start, since config changes are instant, right?**

They aren't instant here. A change to workspace rate limits made through the Rate Limits API, part of the Claude Admin API, takes effect within about an hour. Until it does, requests from that workspace are still held to the previous values. Send the `POST` to `/v1/organizations/workspaces/{workspace_id}/rate_limits/{rate_limit_id}` by around 2 p.m. or earlier.

The same window applies afterward: when you lower or clear the override, the test-time value can stay in force for up to about an hour. A successful response that shows the new number doesn't mean it is being enforced yet.